**I'm running the Claude Agent SDK workshop for my team next week, and I'm worried that we'll burn the first exercise on broken laptops. Is there some preflight step?**

Yes. The anthropics/agent-sdk-workshop repo, built on the Python Claude Agent SDK, includes a script for this:

```
./workshop check
```

Have everyone run it before the timed exercises start, since its purpose is to surface setup problems early. It catches issues such as the wrong Python version, a missing API key, and the slip of pasting the key into `.env.example` when it should have gone into `.env`. It's also the recommended first step for attendees, along with the README.